"Can it give me something I can open in Word, and can it stay short?" a career coach asked the developer who was evaluating agent examples for her practice. She had tried pasting chat answers into a document and reformatting them, and her drafts kept running to several pages.

The developer pointed her to the Resume Generator demo for the Claude Agent SDK, in the anthropics/claude-agent-sdk-demos repository. Its output is a professional resume of 1 page, delivered as a `.docx` file, which is a Word document. The demo researches the named person with web search, then builds the file with the `docx` library. To produce one, the developer runs `npm install` and then `npm start "Person Name"`. The finished page is saved to `agent/custom_scripts/resume.docx`, ready for the coach to open.